**Two jobs for legal experts in a Claude summarization project**

Writing reference summaries is one way for legal experts to contribute to a summarization solution built on the Claude API. Judging the quality of the summaries that Claude generates is another. Doing the second job at scale costs a lot of money and time, so teams often ask the experts to look at only a few summaries, as a validation step ahead of the production deployment. In the list of evaluation methods for a legal summarization prompt, this expert review is called human evaluation.